A university IT technician named Grace is standing up a Zoom Team Chat assistant for the help desk. The Zoom credentials are in place, but she isn't sure how the bot finds its language model key or which port the example uses.

The Zoom plugin's use case "AI-Powered Team Chat Bot with LLM Integration", in the anthropics/knowledge-work-plugins GitHub repository, settles both with environment variables:

```bash
# LLM Integration
ANTHROPIC_API_KEY=    # or OPENAI_API_KEY

# Server
PORT=4000
```

The bot is described as using Claude or GPT for natural language understanding, so `ANTHROPIC_API_KEY` is listed first and `OPENAI_API_KEY` is given as the alternative. The example code reads the Anthropic key when it builds its client:

```javascript
const anthropic = new Anthropic({ apiKey: process.env.ANTHROPIC_API_KEY });
```

For the server, Grace sets `PORT=4000`.